`response.Usage.OutputTokens` and `response.StopReason` in the Anthropic C# SDK correspond to the Claude API wire fields `output_tokens` and `stop_reason`. They follow the SDK's general rule: a C# property is the PascalCase equivalent of the snake_case field name used on the wire. The snake_case names are stored differently in `Anthropic.dll`, so running `strings` on the assembly does not surface them.